Getting a copy of the code ready for development takes two shell commands when the project is the Anthropic SDK for Rust. The repository's bootstrap script goes first and Cargo's build command comes second:

```sh
./scripts/bootstrap
cargo build
```

These two lines are the whole of what the SDK's `CONTRIBUTING.md` lists under the heading "Development setup".